If Claude Tag refuses a plugin archive as you upload it in organization settings, check how many manifests it holds and where they sit. Zipping two plugins together, each with its own manifest, produces an archive that is rejected, because more than one is not allowed. Burying the manifest in nested directories fails as well, since it has to be at the root of the archive or inside a single top-level folder. The manifest in both rules is the file `.claude-plugin/plugin.json`.